A publisher's headline-suggestion tool is moving from Microsoft Foundry (hosted on Anthropic) to Microsoft Foundry (hosted on Azure). It currently uses Claude Fable 5.1 tuned for fast, inexpensive replies, and the developer wants to keep that tuning after the move.

The tuning is the effort parameter, which controls how many tokens Claude spends and is set as `output_config.effort` on a Messages API request. The Azure hosting lists effort only for the Messages API, and for fewer models than the Anthropic hosting does:

- Claude Opus 5.5, Claude Opus 5 and Claude Opus 4.8
- Claude Sonnet 5.6, Claude Sonnet 5.5 and Claude Sonnet 5
- Claude Haiku 5.5

Neither a Claude Fable nor a Claude Mythos model appears there. The developer should pick one of these seven, set the level explicitly because the default differs by model, and test it on real headlines before deploying.